Every tool on and none deferred is the result of leaving both configuration objects out of a toolset in the Claude Messages API's MCP connector (beta). Take this entry in the `tools` array for a calendar server that speaks the Model Context Protocol (MCP):

```json
{"type": "mcp_toolset", "mcp_server_name": "google-calendar-mcp"}
```

Each of the server's tools ends up with `enabled` at `true` and with `defer_loading`, the option that withholds a description from the model initially, at `false`. Those values are the system defaults, which govern when `default_config` and `configs` are omitted.